The static method `fromEnv()` of `AnthropicOkHttpClient` produces a ready `AnthropicClient` in one statement of the Anthropic Java SDK. It takes no arguments, so the Java file contains no key or token. The settings come from system properties such as `anthropic.apiKey` or environment variables such as `ANTHROPIC_API_KEY`. The client still needs a credential from somewhere: without one, the Claude API returns a 401 error.

```java
import com.anthropic.client.AnthropicClient;
import com.anthropic.client.okhttp.AnthropicOkHttpClient;

AnthropicClient client = AnthropicOkHttpClient.fromEnv();
```